**Claude Code auto mode is denying actions with no verdict, but I never got the "isn't eligible" notice. So our gateway is fine, right?**

The missing notice doesn't clear your gateway. Some gateway faults produce a different symptom. When a gateway cuts responses short, or rewrites the results of auto mode's server-side checks into a form Claude Code can't read, you get denials with no verdict in place of the "this session isn't eligible" notice. Check how the gateway handles replies: Claude Code expects responses and streaming events to come back without dropped fields or rewritten tool-use IDs, and the check results travel in the `safeguard_results` field, which the gateway has to keep.